The `message` field of the Claude API's `400` error for an invalid `anthropic-beta` value names the value that caused the failure. The `anthropic-beta` header lists the experimental features that a request enables. For a request that sent `invalid-beta-name`, the message reads:

```text
Unexpected value(s) `invalid-beta-name` for the `anthropic-beta` header. Please consult our documentation at platform.claude.com/docs or try again without the header.
```

The offending name appears between backticks after the words "Unexpected value(s)".